Marcus is a blind data engineer who builds reporting pipelines and hears everything on his computer through speech output. His coworkers have begun working with Claude on the command line, and he wants to join them, but other terminal programs have been hard to follow by ear and he wonders whether this one is worth installing.

The Claude Code CLI, the command-line interface of Claude Code, can be used with a screen reader. Claude Code is how people use Claude in the terminal to write, review, and ship code, so Marcus can take up the same product as his team. Anthropic's Claude Help Center has an article devoted to his case, titled "Use Claude Code CLI with a screen reader," and that is where he should begin.